**What to put in the URL when checking a batch**

Kofi is wiring a status button into an internal tool at a logistics firm. When a dispatcher clicks it, the tool should show how one particular bulk job sent to Claude is going. He is unsure what value identifies the job in the request.

The Claude API's Retrieve a Message Batch endpoint has exactly one path parameter: `message_batch_id`, a string holding the ID of the Message Batch. An example ID is `msgbatch_013Zva2CMHLNnXjNJJKqJ2EF`. It fills the placeholder in `GET /v1/messages/batches/{message_batch_id}`, so the request becomes:

```
GET /v1/messages/batches/msgbatch_013Zva2CMHLNnXjNJJKqJ2EF
```

Kofi stores each batch's ID next to the dispatcher's job record and passes it as a string when the button is pressed.